**"What pricing source is configured?" in tres-settings-management**

The tres-settings-management skill in the TRES Finance plugin for Claude Code answers this question with one read from the TRES MCP GraphQL API:

```graphql
admin { organizationSettings { pricingApiSource peggedStableCoinsToFiat { assetName currency } pricingApiSourcePerAsset { assetName pricingApiSource } } }
```

The skill tells Claude to present three things from the response: the default pricing source, any per-asset overrides, and the pegged stablecoins. All three are fields of `organizationSettings`, the settings that apply to the entire organization.